**Making a deletion depend on a person's consent**

A team wants a person to agree before its agent deletes records. Building a custom "ask the manager" tool won't achieve that with async tools in Claude Managed Agents (beta), where tools are called from scripts: the question stays open, and nothing stops the agent's remaining work. The approval has to sit on the deletion itself. The team can verify consent inside its own code that deletes the records, or set `always_ask` on the tool that performs the deletion.